# Saving Plant Configuration Versus Saving Open Work in Claude for Manufacturing

The Claude for Manufacturing plugin stores plant configuration and working records on private artifact pages, and `shared/replies.md` gives each kind of write its own procedure using the script `plant_setup.py`.

| | Plant setup and rates | Open work |
|---|---|---|
| Pages | `Plant setup: <company>`, `Plant rates: <company>` | `Open work: <company>` |
| Trigger | Onboarding's yes, or a value written back later | No approval gate, since it is a working record; workflow gates are unchanged |
| What is written | Files at `profile_path` and `rates_path` | One block or entry, with `put` (`--remove` drops an entry) |
| Readable view | Setup carries no rate values and can be shared with teammates; rates shows states only and stays private | References and states, never a price |

For configuration, the skill writes the two files and follows the `after_any_change` steps from `install`. On a first save it runs `render` on each file (adding `--kind rates` for the rates file), reads any existing page before publishing, publishes, reads the file back and repeats the `saved` line word for word. `render` rejects a rate value placed in the setup file. A person who answers "yes, folder only" skips the pages; in Cowork the files then last only for that task, and the skill must say so.

For open work, the command is:

```
python3 -I <this skill's folder>/../../shared/scripts/plant_setup.py put --block "<block>" --entry <reference or event id> --text-file <file holding the new text> [--company "<company>"] --by <skill>
```

All other blocks and files stay byte for byte, and the page is saved in the same turn.

One ordering rule covers all three pages. The person sees whichever artifact was published last, so a skill that also publishes a dashboard, register or report page saves the memory page first and publishes its result afterward.